A colleague has sent Tomás, a cautious backend developer, a link that begins with `vscode://anthropic.claude-code/install-plugin`. He hesitates to click it because he doesn't want something added to his editor before he has looked at it.

The link belongs to the Claude Code VS Code extension, and opening it installs nothing by itself. VS Code starts, or comes into focus if it is already running. The extension's chat panel opens, and the plugins dialog appears at the scope choice for the plugin named in the link. Installation waits until Tomás picks a scope, so he can open the link, see which plugin it offers, and decide from there. If his Claude Code doesn't have that plugin's marketplace configured yet, the dialog asks him to add it first.